Attendees of a conference ask questions in an event app, and Claude answers from the programme document. The developer attaches the whole document to every request. She would prefer to hand it over once, point to it afterwards, and have it lapse when the conference is over.

The Claude Files API covers each part of this. It supports uploading a file, referencing that file in messages, and downloading files. It also supports file expiration through `expires_in_seconds`, which suits a programme that matters only for a few days. She should confirm that her document is among the supported file types.

If any of her team's code still uses `files-api-2025-04-14`, documented migration steps from it exist. Those steps, the supported types and the upload, download and expiration details are at `https://platform.claude.com/docs/en/build-with-claude/files.md`.